# Worked example: scoping an account-level whiteboard organizer for Zoom

Suppose a developer plans a Zoom app that imports whiteboards for a whole account, files them into projects, and tidies them afterward. The developer works from the classic OAuth scopes reference in the partner-built Zoom plugin for Claude (anthropics/knowledge-work-plugins), which lists the APIs associated with each scope, or named permission. Because the app acts on the account, the developer selects the `:admin` forms.

| Task | API | Scope selected | Non-admin form listing the same API |
|---|---|---|---|
| Send a file | Upload file for whiteboard import | `whiteboard_file:write:admin` | `whiteboard_file:write` |
| Run the import | Create a new whiteboard by import | `whiteboard_import:write:admin` | `whiteboard_import:write` |
| Check progress | Get whiteboard import status | `whiteboard_import:read:admin` | `whiteboard_import:read` |
| Find projects | List all projects, Get a project | `whiteboard_project:read:admin` | `whiteboard_project:read` |
| File the boards | Create a new project, Move whiteboards to a project | `whiteboard_project:write:admin` | `whiteboard_project:write` |
| Adjust sharing | Update whiteboard share setting | `whiteboard_share_setting:write:admin` | `whiteboard_share_setting:write` |

For cleanup, the developer adds `whiteboard:write:admin`, whose two associated APIs are Update whiteboard basic information and Delete a whiteboard.

The project write scope carries more than this app calls. Its five APIs also include Update project basic information, Remove whiteboards from a project, and Delete a project, and the user-level scope lists the same five.

One scope is left out on purpose. The app never calls Download Imported Whiteboard File, which is listed under `whiteboard_file:read` and `whiteboard_file:read:admin` rather than under the file write scopes.